**Do Claude Code users always need a key to use our LLM gateway?**

*Last time I looked, issuing a key per developer was the only way. Can't they just use their work login?*

They can, starting with Claude Code v2.1.347. From that version on, developers may sign in to the gateway with their company accounts in place of a gateway key. Two conditions apply: developers must reach the gateway through `ANTHROPIC_BASE_URL`, and the gateway must accept tokens issued by your identity provider. Supported providers are Microsoft Entra ID, Okta, and any other OpenID Connect provider that doesn't require a client secret. Check the installed version across your machines first, because the sign-in isn't available on releases older than v2.1.347.